A bioinformatics student copies a colleague's downloader into his project and fills in his account email as the client name. No file-writing tool in Claude Code touched it, so he is surprised when running it is refused.

Claude Code's privacy mod reads scripts at the moment a shell line names them, which closes the case of a script made any way and then run. It finds them by a word match, not a parser: relative names with a script's extension, such as `fetch.py`, and `./name` with no extension. It reads up to `MOST_SCRIPTS` per line and one level only, so a script named inside another script is not followed. Only the line that the shell tool runs is searched, not a field such as `description`. A script holding the address and a word that declares who is calling gets the call refused.